`COMPOSE_FILE` and `COMPOSE_PROJECT_NAME` are terminal variables to set before running Docker Compose commands on a self-hosted Claude Managed Agents stack, for example during a rollback. `COMPOSE_FILE` applies when the stack uses extra Compose files, and it must list every file, including `docker-compose.yml` and any `docker-compose.override.yml`. `COMPOSE_PROJECT_NAME` applies when the stack has a custom project name, which you export under that variable. A two-file list looks like this:

```bash
export COMPOSE_FILE=docker-compose.yml:docker-compose.egress.yml
```